Fatima leads a research-support team at a consulting firm. She has been keeping a spreadsheet that pairs each agent run on AWS with the prompt and tools it was given, and the sheet keeps falling out of date.

The session record itself carries that information. Get Session (Amazon Bedrock), a beta Claude API endpoint, retrieves a Managed Agents session with `GET /anthropic/v1/sessions/{session_id}`, and its sample response embeds the agent configuration in an `agent` object. That object has `id`, `description`, `mcp_servers`, `model`, `multiagent`, `name`, `skills`, `system`, `tools`, `type` and `version`.

In the sample, the `id` is `agent_011CZkYpogX7uDKUyvBTophP`, with an `agent_` prefix, the `type` is `agent`, the `name` is `My First Agent`, and the `version` is `1`. Fatima reads `agent.system` for the prompt text and `agent.tools` for the tool list in place of her spreadsheet columns.